**Guarding a tool dispatcher against a pause mid-call**

A dispatcher that hands every tool call to a parser the moment it appears will sooner or later meet one that is cut short. On the Claude API, a pause can fall partway through a client tool call when the request allows its turn to be paused and resumed. Such a fragment must not be parsed, and it must not be executed. The feature that produces these pauses is Resumable Messages, which is in beta and uses the header `resumption-2026-10-08`.